**Quick sanity check before I change `model` on a busy Slack channel mid-day: what does it touch, and what values are legal?**

It touches work in progress. The Claude Tag `model` setting is the default model for running sessions as well as new ones, so the change isn't limited to future conversations. The Claude Tag API (beta, Claude Enterprise organizations only) accepts a model ID or a model line such as `opus`, up to 128 characters, as long as your organization can use it with Claude Tag:

```json
{"settings": {"model": "opus"}}
```

The name is `Model` in C# and Go and **Model** in claude.ai. If the channel, its workspace and your Slack defaults all leave it unset, the value is `null` and the product's default model is used.